**Review comments on a draft onboarding checklist for Claude Code in the desktop app**

A colleague drafted four lines about the Code tab of the Claude desktop app. Each needs a correction.

> "Closing the app ends your session, whatever environment you picked."

Incorrect for the **Cloud** environment. A session started with Cloud in the environment selector runs in the cloud and continues even if the app is closed.

> "For SSH, install Claude Code on the server first. Tasks there run indefinitely once you disconnect."

Both halves need rewriting. The preparation that the **SSH** environment requires is adding a connection. Desktop then installs Claude Code on the remote machine (your own server, a cloud VM, or a dev container, for instance) automatically on the first connection. A running task can keep going while Desktop is disconnected, but with a Claude account it can stop when its sign-in expires. Please include that warning.

> "Choose the model carefully, because you can't change it afterwards."

The model picker sits toward the right end of the row under the prompt box, and the model can be changed later from that same picker.

> "Claude always asks before touching a file."

Whether it asks is determined by the permission mode, shown in the row under the prompt box. Manual is the mode in which Claude proposes each change and waits. In Auto or Accept edits, Claude applies its file changes, and an indicator such as `+12 -1` appears so the reader can review them in the diff view. The checklist should tell new users to check the mode before sending a task.